While tuning a quiz generator for a language-learning app, a developer rewords one field's `description` in a large schema and notices that the next response takes longer to start. No types or field names changed, so the delay puzzles him.

The app uses JSON outputs, the structured outputs feature that makes Claude's response follow a JSON Schema. Before Claude runs, the Claude API compiles that schema, and for a large schema this step can add latency. Any change to the schema triggers compilation, and an edited `description` counts as a change just as a new property does.

Leaving the schema untouched avoids the compilation that edits cause, but it isn't a guarantee: the API can compile the same schema again. The app's loading state should allow for that extra wait even when the schema hasn't changed.